Safety Cases need reviewers from the customer's own organization once Enterprise Frontier Safeguards (EFS) is set up on Claude Platform. The reason lies in customer-owned storage, the bucket that the customer provides for this beta: using it requires Anthropic Human Review to be off. With Human Review off, people at the organization must do the reviewing, so reviewers belong in the staffing plan.